An administrator setting up laptops for a design agency tries to add the company's plugin catalog in VS Code. It fails, and he cannot tell which address he entered. Later a plugin refuses to load and gives him no lead.

The view he is using is Manage plugins in the Claude Code extension for VS Code, and the catalog is a plugin marketplace. Claude Code 2.1.336, released December 3, 2026, made this view more informative. When adding a marketplace fails, it displays the source that was tried. Load errors tell him where to look. In the extension's new look, each installed plugin gained a switch and a single menu, and it reports when a server fails. The switch, menu and server-failure notice are limited to the new look.